Known gaps keep getting written down and forgotten at a fitness-coaching startup. Someone notes that a safeguard around the company's Claude organization is not working, and no ticket ever gets opened to fix it.

When a person attests to a control as Failed in Security posture on Claude Platform, the Compliance API Activity Feed activity carries the status `control_failed`. Anthropic's sample rule alerts on it so that someone follows up on the control:

```sql
type == "org_security_control_attestation_updated"
AND status == "control_failed"
AND actor.type != "system_actor"
```

The startup's developer translates this for the security information and event management (SIEM) system that stores the activities. She runs it over the time since its last completed run by `stored_at`, the time of storage, because activities can arrive late. Excluding `system_actor` keeps out automatic changes such as a `lapsed` attestation, which retain the earlier `status`.